vendor-ai-review, the skill in Anthropic's ai-governance-legal plugin that checks a vendor's AI terms against a legal team's governance positions, produces output in four parts. It gives a bottom line, a term-by-term review, recommended redlines (proposed edits to the contract language), and routing for the situation in which the vendor won't move. The skill is published in the anthropics/claude-for-legal repository on GitHub.